An engineer holding Admin API credentials for two Claude organizations can confirm which one a script is acting on before it changes anything. The check returns JSON like this:

```json
{
  "id": "12345678-1234-5678-1234-567812345678",
  "type": "organization",
  "name": "Organization Name"
}
```

This object identifies the organization to which the credential belongs, and it comes from `/v1/organizations/me`. With the Anthropic Python SDK, the same lookup is:

```python
client = anthropic.Anthropic()
organization = client.organization.retrieve()
print(organization.id, organization.name)
```